More tokens in the usage figures after a move from Claude Haiku 4.5 to Claude Fable 5.1 do not necessarily mean that prompts grew. The same text is counted about 30 percent higher on Claude Fable 5, 5.1 and 5.2 and Claude Mythos 5, 5.1 and 5.2 than on models before Claude Opus 4.7, and the precise gap varies with content. Those higher numbers are the ones that get billed. Their origin is the tokenizer introduced with Claude Opus 4.7, which all six models share and which their usage and billing reflect.